Luis, treasurer of a regional arts foundation, is comparing Claude's Team and Enterprise plans. He assumes that the foundation must choose Enterprise to keep its grant files out of model training and to get recognized security certifications.

That assumption is wrong, because default data handling is the same on both plans. Neither Team nor Enterprise data is used for training by default, default privacy is identical, and both carry the same security certifications: SOC 2, ISO 27001 and ISO 42001. One exception to the training default applies on either plan. When a staff member clicks thumbs-up or thumbs-down on a response, that conversation goes to Anthropic as feedback and may be used to improve Claude; Owners can turn this on or off. Luis can set these three points aside and base the plan decision on other differences.